`503` and `403` `remote_sessions_not_enabled` each hint at an organization-level restriction when the Claude Tag API (beta, Claude Enterprise organizations only) refuses an addition to a Bundle. A `503` on every try can mean that the organization stores its data outside the US. The `403` code is one that an organization can get if it isn't enabled to run Claude's sessions in the cloud. To confirm what the organization can change, ask its Anthropic account team.